**`validate_fields.py` and `verify_output.py`: checks on both sides of the fill**

`validate_fields.py` and `verify_output.py` are the two checking scripts in Anthropic's PDF form filling workflow for Agent Skills. The first runs at Step 3, before the form is filled, and any validation errors must be fixed before continuing:

```bash
python scripts/validate_fields.py fields.json
```

The second runs at Step 5, on the filled document:

```bash
python scripts/verify_output.py output.pdf
```

When this verification fails, the workflow returns to Step 2, where the field mapping in `fields.json` (the values for each form field) is edited.